**Who gets the answer when one helper wakes another?**

Lena, a tech lead working in an interactive Claude Code terminal session, has a reviewer helper that needs one more check from a test-runner helper that finished earlier. She has been relaying messages between the two herself.

Both helpers are subagents, assistants with their own context windows. A subagent that has the `SendMessage` tool can send the message that resumes another agent. In an interactive terminal session, the resumed agent reports back to the subagent that resumed it, and that subagent waits for the result before finishing its own work. So the reviewer can resume the test runner and include the answer in its review.

There is one exception. When a subagent messages an agent it reports to, such as its own launcher, Claude Code resumes that agent without redirecting its results.